# Telling Apart the Look-Alike Identifiers of Threshold Compaction

`compact-2026-01-12` and `compact_20260112` contain the same digits and do different jobs. Both belong to threshold compaction, a beta feature of the Claude Messages API that summarizes older context once input tokens reach a trigger.

| Identifier | What it is |
| --- | --- |
| `compact-2026-01-12` | The required beta header, written with hyphens |
| `compact_20260112` | The edit that opts a request in, written with an underscore |
| `context_management.edits` | The place in the request where that edit goes |
| `/v1/messages` | The endpoint to which the data handling terms apply, when used with `context_management` |

**The hyphenated name grants access.** A beta header opens experimental features and new model capabilities that are not yet part of the standard API. A Messages API request that uses threshold compaction must include `compact-2026-01-12`. No second header is required for the feature, and the Messages API is the only API for which this one is listed. Managed Agents, where compaction is always on, has no entry for it.

**The underscored name turns the behavior on.** With the `compact_20260112` edit in place, compaction begins when input tokens reach the trigger. The default trigger is 150,000 tokens and the lowest allowed value is 50,000.

**The endpoint and parameter define the data terms.** For `/v1/messages` with `context_management`, threshold compaction is eligible for zero data retention, with restrictions that apply to Covered Models. The server performs the compaction and returns the results in the API response, through which they make a stateless round trip.